**Practice exercise: predict what a 0.20.0 server does**

Release 0.20.0 of self-hosted Claude Managed Agents departs from 0.18.0 in three places: the reading of custom header names in `inference.headers`, the headers forwarded during trace export, and the effect of the `OTEL_LOGS_EXPORTER` environment variable. For each configuration carried over from 0.18.0, predict the outcome and then check the answer.

**1. `inference.headers` contains `x_team_id` and `x-team-id`.**
The server doesn't start. It treats an underscore in a header name as a hyphen, which turns these into one repeated name. Remove either one.

**2. `inference.headers` contains `x_api_key`.**
This also blocks startup, for a different reason: the name is read as `x-api-key`, which is reserved. Delete it.

**3. Traces are exported, and an MCP server rejects every header it doesn't know. It knows `traceparent`.**
The MCP server needs a change. With trace export on, 0.20.0 passes along a caller's `tracestate` header as well as `traceparent`, so `tracestate` has to be allowed there. A model gateway that rejects unknown headers needs the same allowance.

**4. `OTEL_LOGS_EXPORTER` is `otlp`, left over from a shared environment template.**
Release 0.18.0 ignored the variable. On 0.20.0 the server log goes to your OpenTelemetry collector, and lines in that log can identify people. Unset the variable unless exporting the log is what you want.

**5. `OTEL_LOGS_EXPORTER` is `stdout`.**
Startup fails. The accepted values are `otlp`, `console`, and `none`, and anything else keeps the server from starting.